A Claude Skill is able to reference knowledge that has been stored in a Claude project. Skills are folders of instructions, scripts and resources that define how Claude carries out a task, and projects are hubs of uploaded reference material. As an example, a Skill called "customer call prep" might pull from customer profiles that were uploaded to a project's knowledge base. The Skill defines the preparation process, and the profiles held in the project supply the details about each customer.